**Sizing a document library before uploading it**

An architecture studio wants Claude to answer questions about years of project binders. Most are modest PDFs, one is 620 MB, and the collection grows every month. The developer needs to know what will fit.

The Claude Platform Files API, which stores uploads for reuse in Messages API requests, sets two ceilings. A single file can be at most 500 MB. All files belonging to one organization can total at most 1 TB. The 620 MB binder is over the per-file maximum and can't be stored as it is.

The 1 TB figure covers the whole organization, so every team's uploads count toward it. A Python script can total the stored sizes, and listing is free:

```python
total = sum(f.size_bytes for f in client.files.list())
print(f"Stored: {total} bytes")
```

Files stay until they are deleted or reach an optional expiry, so old binders remain unless one of those happens.